**Anthropic's design principles for agents. What's the list?**

Anthropic's guide "Building effective AI agents" names five agent design best practices:

1. Start simple, scale intelligently.
2. Choose the right model for the job.
3. Practice modular design.
4. Extend capabilities with Agent Skills, which are modular capability packages that give agents specialized knowledge, workflows and tool integrations.
5. Build observable systems that explain themselves.

The guide presents these as foundational principles, covering them in its chapter on common architecture patterns before it turns to specific designs such as single-agent systems.